# Troubleshooting: developer tools that fail in Claude Code's Bash sandbox

**Applies to:** Claude Code sessions with Bash sandboxing on.

**Before anything else:** press `Ctrl+O`. The transcript viewer opens, and you can read the error text of the command that failed. Match it against the entries below.

**`jest` hangs or fails.** The culprit is `watchman`, which is incompatible with the sandbox. Use `jest --no-watchman`.

**`docker` commands fail.** Run `docker` unsandboxed.

**`gh`, `gcloud`, or `terraform` fails TLS verification.** On macOS, run the program unsandboxed.

**`ssh`, `dig`, or a database client prints `Network is unreachable`, `Could not resolve host`, or `Operation not permitted`.** These programs also need to run unsandboxed.

> Warning: a command running unsandboxed has the same access to files and hosts as you do.

**Git prints `gpg: signing failed: No secret key`.** Make the commit outside the sandbox.

**Git prints `unable to unlink old`.** Finish the operation outside Claude Code.

**Git prints `could not lock config file .git/config`.** Run that command outside Claude Code.

**Git prints `Unable to create '…/index.lock'`.** Restart at the repository root.

Note the difference among the Git entries: the signing error calls for leaving the sandbox, two errors call for leaving Claude Code, and the `index.lock` error calls for a restart from the root of the repository.